# Test plan for a response handler on Claude message threads with fallbacks

The handler under test runs on the Claude API with message threads (beta, header `message-threads-2026-08-12`) and sends `fallbacks` on every request for server-side fallback. It decides whether the next turn is a continue request (new messages only) or a create request (a new thread). After a fallback, its policy matches the SDK thread helper: repeat the request with `model`, `fallbacks`, and other parameters unchanged.

| Case | Mock response | Expected action |
|---|---|---|
| 1 | Ordinary stop, no `fallback_message` in `usage.iterations` | Continue from the `id` |
| 2 | `stop_reason: "refusal"` | Refusal recovery: a create request that omits or rephrases the turn |
| 3 | Refusal containing a `compaction` block | Skip case 2's recovery; the summary was refused and nothing was stored |
| 4 | `stop_reason: "schema_enforcement_failed"` (models later than Claude 5.5) | Mismatch recovery: no tool calls run, new thread without the response |
| 5 | Ordinary stop with a `fallback_message` entry | Full create request with the `server-side-fallback-2026-07-01` header |
| 6 | Reply to case 5's request, no entry | The requested model answered and the thread is stored; continue from this `id` |
| 7 | Reply to case 5's request, entry present | Nothing is stored; send another full create request next turn |

**Order.** Assert that `stop_reason` is examined before `usage.iterations`.

**Re-entry.** Responses to rebuilding create requests must pass through the same checks from the top. A refusal returned to case 5's request should land in case 2.

**Repetition.** Run case 7 many times in a row. Sticky routing might send create requests that include `fallbacks` straight to the fallback model for about an hour, so a full upload on every turn is a possible outcome, and the handler should not treat it as a fault.